Four things need answers at the outset of building a skill: the capability it should give Claude, the user phrases or contexts that should trigger it, the format its output is expected to take, and whether test cases should be set up to verify that it works. Anthropic's `skill-creator` skill, in the GitHub repository anthropics/claude-plugins-official, groups these four questions under a step it calls "Capture Intent".